**Exercise set: Claude API requests in the Python SDK**

**Exercise 1.** A developer wants JSON from `claude-sonnet-5` and prefills the reply, meaning that the last message is an assistant message holding the start of the answer. What comes back?

```python
messages=[
    {"role": "user", "content": "List three rivers as JSON."},
    {"role": "assistant", "content": "{"},
]
```

*Solution.* Prefill is unsupported on Claude 4.6 and later models and on Claude Mythos Preview. The status is 400 and the error is:

```json
{
  "type": "error",
  "error": {
    "type": "invalid_request_error",
    "message": "This model does not support assistant message prefill. The conversation must end with a user message."
  }
}
```

**Exercise 2.** Repair the request.

*Solution.* Delete the assistant entry so that the user message comes last. Control the format with structured outputs if the model supports them, with `output_config.format`, or with instructions in the system prompt.

**Exercise 3.** The prompt now asks for a very long document with `max_tokens=128000`, and the code needs only the finished text. Write the call.

*Solution.*

```python
client = anthropic.Anthropic()

with client.messages.stream(
    model="claude-sonnet-5",
    max_tokens=128000,
    messages=[{"role": "user", "content": "Describe the major rivers of each continent in depth."}],
) as stream:
    message = stream.get_final_message()

text = next(block.text for block in message.content if block.type == "text")
```

The SDK reads the stream itself, and `message` is the same complete `Message` that a non-streaming call would produce.

**Exercise 4.** Where is the request ID for the failed call in Exercise 1, and where is it after a successful `client.messages.create(...)`?

*Solution.* The failure exposes it on the SDK error as `request_id`. The success exposes it on the response as `message._request_id`.